Three languages run side by side at a furniture marketplace: a PHP storefront, a Go pricing service and a Java order backend. All three need to hand an AWS-signed identity token to their Claude client, and an engineer who copied the setting's name from a Python prototype cannot find it in the other SDKs.

The setting belongs to Workload Identity Federation for the Claude API, which exchanges an OIDC identity token for access. Each Anthropic SDK names the option that supplies the identity token differently:

| SDK | Option |
|---|---|
| Python | `identity_token_provider` |
| TypeScript | `identityTokenProvider` |
| PHP | `identityProvider` |
| C# | `IdentityTokenProvider` |
| Go | `option.WithFederationTokenProvider()` |
| Java | `IdentityTokenConfig` |
| Rust | `.identity_token()` |

The storefront therefore uses `identityProvider`, the pricing service uses `option.WithFederationTokenProvider()`, and the order backend uses `IdentityTokenConfig`. Where the option takes a token provider, the SDK calls AWS STS again on each refresh.